**Microsoft Foundry variables that stop in-app Entra ID sign-in**

Each of these variables, set in a computer's managed settings, stops Claude Code from using or offering in-app Entra ID sign-in for Microsoft Foundry while **Azure AI Foundry base URL** in the Enterprise Admin Console is empty:

```text
ANTHROPIC_FOUNDRY_API_KEY
ANTHROPIC_FOUNDRY_AUTH_TOKEN
AZURE_CLIENT_SECRET
AZURE_CLIENT_CERTIFICATE_PATH
AZURE_FEDERATED_TOKEN_FILE
AZURE_PASSWORD
AZURE_CONFIG_DIR
AZD_CONFIG_DIR
IDENTITY_ENDPOINT
MSI_ENDPOINT
AZURE_POD_IDENTITY_AUTHORITY_HOST
AZURE_CLIENT_ID
AZURE_AUTHORITY_HOST
AZURE_TOKEN_CREDENTIALS
```

Once a base URL is entered, the last three no longer block that sign-in. The first eleven then count as cloud credentials that stop Claude Code from using the console connection.